**No reason to gray out the message box**

A veterinary supply wholesaler's assistant sometimes launches a long comparison of product labels across many helper agents. The developer disables the message box for the duration and queues a second comparison, of shipping rates, until the first finishes.

The queue isn't needed for workflow runs in Claude Managed Agents (beta), and a run doesn't tie up the assistant. A workflow is a program that an agent writes to run many agents, and the server runs it in the background. The agent that the session runs is free during that time: it can keep working, it can end its turn, and it can check on the run.

A session can also have several runs open at the same time. The label comparison and the shipping-rate comparison can be two workflow runs in one session, open side by side.